For Claude Tag, the Claude account you connect has to come from the same organization that the Slack workspace is paired with. If your browser is signed in to some other Claude account, sign out at claude.ai before trying, then connect an account that belongs to the paired organization. A mismatch shows up in two places after you select **Connect Claude account**: the browser page refuses, and Claude DMs you "This workspace is connected to a different Claude organization".